Finance analysts at a company on an Enterprise account work with Claude inside spreadsheets and slide decks, and the research group uses Claude Science. A governance manager asks whether transcripts of those sessions can be retrieved the same way as Claude Code transcripts, and how settled that coverage is.

The Compliance API local session endpoints do return them. Anthropic's changelog says these endpoints also return transcripts of Claude Science sessions and of Claude for Microsoft 365 sessions in Excel, PowerPoint, Word, and Outlook. The status differs, though. This coverage is in beta for Enterprise organizations, while the session endpoints for Cowork and Claude Code sessions are generally available. The manager can retrieve the analysts' Excel and PowerPoint sessions and the researchers' Claude Science sessions, and should note in her plans that those sources are still beta.